**Q: My non-interactive mcpdo command exited while an elicitation from the server was still unanswered. Is it gone, or can it still be answered?**

It can still be answered, for a limited time. When a non-interactive command in the MCP Inspector v2 mcpdo tool leaves an elicitation parked, the background daemon `mcpdod` holds it in memory along with the open connection it belongs to. The parked elicitation stays there until one of two things happens: someone answers it, or it expires after 10 minutes. The end of the command does not discard it, because the daemon is a separate process that keeps running between commands while a connection is open.